# Briefing: Where Agent Skills Fit in Agent Architecture

**Subject.** Agent Skills are modular capability packages that give an agent specialized knowledge, workflows and tool integrations. Anthropic's guide "Building Effective AI Agents" assigns them a role in both single-agent and multi-agent designs.

**A check before scaling up.** The guide advises against relying on a single agent when the perfect answer is required on the first attempt 100% of the time, and it recommends multi-agent architecture for complex problems or for the highest level of accuracy. Teams are nonetheless told to pause first and ask whether specialized skills added to the one agent might meet their accuracy requirements more efficiently.

**Skills in one agent.** The guide's illustration is a hypothetical research agent connected through the Model Context Protocol (MCP) to systems that include content repositories, business tools and development environments. Those connections let a single agent use multiple tools on a relatively complex task. Three kinds of skill shape its work:

- Research methodology skills guide systematic literature review approaches.
- Data correlation skills supply frameworks for identifying meaningful patterns.
- Business intelligence skills keep insights aligned with organizational priorities.

With these Skills, the guide says, the agent applies proven frameworks instead of reasoning from first principles, which improves both accuracy and efficiency.

**Skills across many agents.** A multi-agent system might have orchestrators delegating to specialists, or a hierarchy in which senior agents manage subagents, with communication passing directly between agents or through shared memory and message queues. In such a system, the guide notes that Agent Skills can be strategically distributed among the agents to create deep specialization.